**New to email marketing here. If I want help writing a newsletter for Brevo, which skill in the Automations.app plugin do I want, and does it do more than the body text?**

Look at brevo-campaign-drafts. It belongs to Brevo Skills – Automations.app, a plugin in the Claude marketplace, and it drafts a Brevo email campaign or newsletter. The listing says the draft comes with five things: audience criteria, a subject, preview text, merge fallbacks and a pre-send review. Audience criteria define who should receive the email. Merge fallbacks are the defaults shown when a personalized field has no value for a contact, and the pre-send review is a check before the message goes out.